**Matching AI governance tasks to Claude for Legal commands**

Deciding whether an AI use case is approved, conditional, or no is the job of `/ai-governance-legal:use-case-triage`. Checking a vendor's AI terms against governance positions falls to `/ai-governance-legal:vendor-ai-review`. To get an AI impact assessment in house format, a team runs `/ai-governance-legal:aia-generation`, and to track the role and risk tier of each system under the EU AI Act, it uses the per-system inventory in `/ai-governance-legal:ai-inventory`. All four belong to the `ai-governance-legal` plugin in Anthropic's Claude for Legal.